**Troubleshooting: surprises in Claude Code 1.0.x sessions from mid-2025**

Each entry depends on the installed version, so begin with:

```
claude --version
```

**"I pressed Ctrl+Z to undo my typing and Claude Code disappeared."**
Claude Code was suspended. Version 1.0.44 (July 7, 2025) changed Ctrl+Z to suspend it, and running this command resumes it:

```
fg
```

The expectation of undo came from version 1.0.33 (June 24, 2025), which introduced prompt input undo on Ctrl+Z and on the vim `u` command.

**"Ctrl+U does not undo my prompt input."**
That binding lasted one release. Version 1.0.44 moved undo to Ctrl+U, and version 1.0.45 (July 10, 2025) changed it to Ctrl+_ to avoid breaking existing Ctrl+U behavior. The new key matched zsh's undo shortcut.

**"I need to get to another conversation from inside Claude Code."**
The `/resume` slash command, added in 1.0.27 (June 18, 2025), was introduced for switching conversations within Claude Code. An earlier version predates it.

**"A colleague wants to see this conversation."**
Version 1.0.44 added `/export`, a command for quickly exporting a conversation for sharing. On a version older than 1.0.44, the command had not yet been released.

**"Uploading an image produced an API size limit error."**
Compare the version number with 1.0.28 (June 24, 2025). In that release Claude Code began resizing images before upload, and the purpose of the change was to prevent API size limit errors.